`BetaFederationIssuer`, the Claude API's beta object for a registered external OIDC identity provider, includes three timestamp fields and three actor ID fields. The timestamps are `created_at`, `updated_at` and `archived_at`. Their actor counterparts are `created_by_actor_id`, `updated_by_actor_id` and `archived_by_actor_id`. In an example response from Get Federation Issuer, one pair looks like this:

```json
"created_at": "2024-10-30T23:58:27.427722Z",
"created_by_actor_id": "created_by_actor_id"
```